**Q: which ID goes in the URL for the Claude Tag workspace update?**

Use the workspace's identifier, a string that starts with `slws_`. It fills the `id` path parameter of the Claude API's beta Update Slack Workspace endpoint, which changes the Claude Tag settings a Slack workspace stores:

```
POST /v1/organizations/claude_tag/slack_workspaces/{id}
```

In a curl command, the URL is `https://api.anthropic.com/v1/organizations/claude_tag/slack_workspaces/$ID`, with `$ID` holding the `slws_` value. The prefix gives you a quick check: if the string you are about to put in the path does not begin with `slws_`, it is not the identifier this endpoint asks for. The identifier goes in the path, while the request body carries the `settings` to change.